Every `tool_use` block that Claude emits needs a matching `tool_result`, which shapes how a Ruby Model Context Protocol (MCP) client records a turn. If Claude requests several tools in one response, their results travel together rather than in separate messages. The MCP client tutorial for Ruby first adds Claude's own response with the role `assistant`, then adds `{ role: "user", content: tool_results }` containing the whole set, and only then calls Claude again. Both entries are appended to the `messages` history.